**Q: Some of our developers sign in to Claude Desktop with outside accounts or set up their own provider. How do I block experimental Code Mode for them, and is there anything to watch out for?**

The Claude Desktop notice of 2026-12-02, which announced Code Mode for the Code tab, said to set `CLAUDE_CODE_EXPERIMENTAL_CODE_MODE` to `0` in Claude Code managed settings. Covering people who use an account outside your organization or set up their own provider required an MDM policy or a managed settings file.

Two warnings came with it. If you create new managed settings, also set `parentSettingsBehavior` to `"merge"` there, to keep Desktop's policy. On Windows, a new managed settings file stops WSL sessions until you allow them. The setting also turns Code Mode off in the terminal.